**`removed` in `McpSetServersResult`**

`removed`, a field of the TypeScript Agent SDK's `McpSetServersResult`, lists MCP servers that Claude Code disconnected because a `setMcpServers()` call didn't name them. Outside a cloud session this covers two groups: servers that an earlier `setMcpServers()` call added, and in-process SDK servers. Other unnamed servers keep running and stay out of the list. Among them are the stdio, HTTP and SSE servers from the `mcpServers` option, servers from settings files, and plugin-provided servers.